**Decision guide: does a request fit the Video Editor AI plugin?**

Four questions help match a video task to Video Editor AI, a plugin in the Claude marketplace. The answers follow the claims of its listing.

**1. Is the starting point the person's own video?** The plugin includes two skills, library-video-edit and library-video-edit-megascenes. A skill here is an instruction for Claude that states when it applies, and both apply in the same situation: someone wants an edited MP4 video file made from a video of their own.

**2. Where is the video kept?** The listing says that the video comes from the user's MegaScenes library. Alongside the two skills, the plugin includes an item named "Video Editor AI Megascenes", and megascenes.com is the site it connects to.

**3. What kind of change is wanted?** The listing presents the plugin as a clip editing studio, and the work it names is trimming and editing with cuts, transitions and effects. It adds that the initial renderer has no generative media model in it.

**4. What should come back?** The output is a finished MP4. Both skills direct Claude to create that file with MegaScenes and then give the person its file link.

As an example, a person has a video in their MegaScenes library and asks Claude to trim it, make a few cuts and add transitions. The request starts from their own video, asks for edits that the listing names, and ends in an MP4, so it matches the condition of library-video-edit and of library-video-edit-megascenes alike.